For an organization under a restricted compliance configuration, such as zero data retention, `compliance_configuration_restricted` is the `403` code on every `POST` request to the Claude Tag API (beta, Claude Enterprise organizations only). There is no exception for a `POST` that merely clears a value. `DELETE` requests are still accepted. Such an organization may also remove a channel while Claude is on in it, which other organizations can't do. The Anthropic account team can explain what remains changeable.